`count_tokens`, reached through `client.beta.messages` in the Anthropic Python SDK, can measure what a context editing configuration saves. Context editing is a Claude API beta, so the call carries `betas=["context-management-2025-06-27"]`. The example tests tool result clearing with a threshold of 30,000 input tokens and five retained tool uses, then subtracts the edited count from the original count.

```python
client = anthropic.Anthropic()

response = client.beta.messages.count_tokens(
    model="claude-opus-5-6",
    messages=[{"role": "user", "content": "Continue our conversation..."}],
    betas=["context-management-2025-06-27"],
    context_management={
        "edits": [
            {
                "type": "clear_tool_uses_20250919",
                "trigger": {"type": "input_tokens", "value": 30000},
                "keep": {"type": "tool_uses", "value": 5},
            }
        ]
    },
)

saved = response.context_management.original_input_tokens - response.input_tokens
print(f"Savings: {saved} tokens")
```